User-level Zoom integrations have two requirements according to the Zoom plugin for Claude in Anthropic's knowledge-work-plugins repository: the authorization code flow, and an authorization callback URL. That URL is needed in User OAuth mode and can be looked up in Zoom Marketplace under the OAuth redirect/allow list. The plugin's REST API environment variables reference places it in the `.env` key named `ZOOM_REDIRECT_URI`.